# Context and tools in Anthropic's business development work with Claude

Business development reps (BDRs) sit at the beginning of the sales process, where they qualify inbound demand and build outbound pipeline. John Albert, a BDR at Anthropic, gave an account on August 7, 2026 of how his team does this work with Claude, and the idea of context runs through it.

Albert's premise is that "Claude drafts against the context you give it." From this he draws a practical recommendation: give Claude examples of how the team works. On the outbound side, those examples can include messages that succeeded and the team's ideal customer profile, which describes the kind of account the team looks for. His team's overnight prospecting skill shows the principle in use. It connects to Salesforce, sales tools like Apollo and Common Room, Gong and the data warehouse, and it validates its research against outbound guidance and ideal customer profile criteria that the team has curated.

Curated context is one of three ingredients in Albert's summary of the setup. The others are skills, which are reusable workflows in Claude, and scheduled tasks, such as the overnight prospecting run. Taken together, he wrote, the three make Claude "an always-on business development partner."

The same emphasis shapes what he tells other teams. The advice he ranks as his best is simply to begin experimenting, and his stated reason concerns inputs: "The more context and tools you give it, the more you can get done."